**Q: No Docker on this laptop. Can I still isolate Claude Code's MCP servers and hooks, and not only shell commands?**

Yes, start with the sandbox runtime, the `@anthropic-ai/sandbox-runtime` package. It wraps the whole Claude Code process, so file tools, MCP servers, and hooks are restricted along with shell commands. It runs on the host operating system without a container, needs no Docker, and takes low setup effort.

Claude Code's built-in sandboxed Bash tool also works without Docker, but it covers only Bash, PowerShell, and Monitor tool commands and their child processes, leaving MCP servers and hooks running on the host. The sandbox runtime is a beta research preview, and its configuration format may change as the package evolves.